A sales enablement manager wants two views built on Zoom IQ. In one, a rep sees the scores given on her own calls. In the other, the manager sees coaching results across everyone. She asks the developer whether these need different permissions.

The developer consults the classic OAuth scopes reference shipped with the Zoom plugin for Claude in anthropics/knowledge-work-plugins. It lists two coaching scopes, which are named OAuth permissions. `iq_coaching:read` is described as "View your coaching information", and `iq_coaching:read:admin` as "View all coaching information". Both are associated with the same API, Get conversation scorecards, listed in a current version and as Get conversation scorecards [Deprecated]. Going by the descriptions, "your" fits the rep's personal view and "all" fits the manager's, while the call itself is the same in each.